A sales operations lead at a logistics software firm wants a first-hand account of a sales team using AI for daily work, written by someone who does the job. One such account is "How Anthropic's business development team uses Claude to run inbound and outbound at scale," an article on claude.com by John Albert, a business development rep (BDR) at Anthropic. It was published August 7, 2026, is filed under the product Claude Cowork, and is listed as a 9-minute read. Albert describes three kinds of work his team gives Claude: researching account books (the sets of accounts that reps work), drafting replies to customers, and handling the ad-hoc requests that used to queue behind data teams. He walks through the individual skills and scheduled tasks behind that work.